Before her office staff add anything to Claude, Priya, who manages operations at an architecture practice, likes to note down what each add-on actually exposes. A colleague has asked for one that finds air fares for site visits, and Priya wants the exact name to put in her notes.

The lastminute.com listing in the Claude marketplace answers this under its "Tools" heading. It names a single tool:

```
search_flights
```

That is the only entry in the list. The listing's description is wider than the tool's name: it says users can search, compare and book flights, dynamic packages (flight + hotel) and hotels across global airlines and hotel suppliers. Priya therefore records both things, the described scope and the one named tool, `search_flights`. She can check them at claude.com/marketplace/plugins/lastminute-com, the same page that carries the "Add to Claude" link.